**Charts in artifacts on a trimmed-down deployment**

Mei teaches statistics at a college where IT switched off Claude Desktop's nonessential services. She got used to asking for plain tables, because charts and flow diagrams in artifacts did not work.

She can ask for charts again after an update. In Claude Desktop v2.37337.1 (2026-10-13), the managed configuration key `disableNonessentialServices` stopped turning off Chart.js, Grid.js and Mermaid in artifacts, and those three libraries began to come with the app. IT can leave the key as it is and install v2.37337.1 or later.

The college's administrator has a second change to note from that release. For `sshTransport`, a beta key, a value that cannot be read began to count as `builtin`. If SSH sessions use `builtin` although another value such as `system-openssh` was intended, the administrator checks how the value was written.